# Troubleshooting: Claude Tag quotes a web page but cannot open it

**Symptom.** In a Slack channel, Claude Tag quotes text from a site, yet a direct request to the same host from its task is blocked.

**Cause.** Two separate paths are involved. Web search runs on Anthropic's servers, outside the connection, domain and environment layers. A direct request from an Anthropic-hosted environment crosses Agent Proxy, the network boundary, which blocks anything that matches no connection rule, no domain entry and no environment setting.

**Check the protocol first.** Only HTTP and HTTPS cross Agent Proxy at all.

**Check the network level next.** The environment layer starts at Trusted access, a documented set of package registries and developer hosts. A host outside that set needs something else to let it through.

**Fixes**

1. Add a domain entry for the host to an access bundle that applies to the channel. The entry passes the host with no credential attached and allows only read requests until you change its methods.
2. Use allow-all egress, which is a `*` domain entry with its ports listed. Any host gets through on those ports, with no credential, for the methods the entry allows.
3. Create an organization-shared environment from the Cloud environments page in Organization settings, give it a more permissive level (Full access allows any domain), and pin it on the scope, such as the channel or workspace.

**If the new environment is missing from the picker,** check where it was made. Environments created at claude.ai/code belong to an individual account and never appear there, so create it again from Organization settings.